Someone who wants help with search engine optimization (SEO) inside Claude can look in the Claude marketplace on claude.com for a plugin whose tagline reads "SEO made simple." That plugin is OpenSEO. Its marketplace page includes a link labeled "Add to Claude," so the plugin can be added to Claude directly from the place where it is described.